`check-session-health` is a job in the `issue-poller.yml` GitHub Actions workflow of Anthropic's archived riv2025-long-horizon-coding-agent-demo repository. It was missing its `role-to-assume` setting. LEARNINGS.md reports that the omission was identified and fixed in the course of deploying the project, and cross-references runtime issue #16. After that fix, the workflow audit in LEARNINGS.md found no remaining hardcoded values to change in `issue-poller.yml`.